Four optional nested attributes, `all`, `except`, `none` and `only`, are how the Anthropic Terraform provider states which tool results may supply URLs to the web_fetch tool of a Claude Managed Agents agent. The same set of four appears twice in the `anthropic_beta_agent` resource: once for the results of custom tools and once for the results of web_search and web_fetch. Those two blocks, both under `web_fetch.url_sources`, are called `client_tool_results` and `server_tool_results`.

```terraform
url_sources = {
  client_tool_results = { all = {} }
  server_tool_results = {
    only = { tools = [{ name = "web_search" }] }
  }
}
```